**I'm parsing the federation rule that comes back from an archive call. What's nested inside `match` and `target`?**

In the example `FederationRule` response of the Claude API's Archive Federation Rule endpoint, `match` holds the rule's match conditions in four keys: `audience`, `claims`, `condition` and `subject_prefix`. The `target` object identifies who the OAuth token is minted for; in the example it has `"type": "service_account"` along with `service_account_id` and `service_account_name`. With placeholder values, the two objects look like this:

```json
{
  "match": {
    "audience": "audience",
    "claims": { "foo": "string" },
    "condition": "condition",
    "subject_prefix": "subject_prefix"
  },
  "target": {
    "service_account_id": "svac_01SDCCSbTxrXDpWc1phhtcfK",
    "type": "service_account",
    "service_account_name": "service_account_name"
  }
}
```

Note that `claims` is itself an object rather than a string.